`--static <output_path>` is an option of `generate_review.py`, the results viewer script in Anthropic's skill-creator skill (claude-plugins-official repository). It writes a standalone HTML file instead of starting a server. The skill prescribes it for Cowork or headless environments, where `webbrowser.open()` is not available or there is no display. In this mode, clicking "Submit All Reviews" downloads the user's feedback as `feedback.json`. After the download, that file has to be copied into the workspace directory so that the next iteration picks it up.